**Q: How can I tell whether someone in my Zoom Video SDK session on Windows is sharing their desktop or a second camera?**

Call `getShareType()` on the share action, the `IZoomVideoSDKShareAction` object that represents one specific share stream. According to the screen share subscription guide in the video-sdk skill of the Zoom plugin (anthropics/knowledge-work-plugins), `IZoomVideoSDKShareAction::getShareType()` returns one of these values:

- `ZoomVideoSDKShareType_Normal` for a desktop or window share.
- `ZoomVideoSDKShareType_Camera` for a camera share, meaning a second camera.

The share action arrives as the `pShareAction` argument of the `onUserShareStatusChanged` callback, so you can read the type there. The guide's example uses it to pick an aspect mode:

```cpp
ZoomVideoSDKShareType type = pShareAction->getShareType();
ZoomVideoSDKVideoAspect aspect = ZoomVideoSDKVideoAspect_Original;
if (type == ZoomVideoSDKShareType_Camera) {
    aspect = ZoomVideoSDKVideoAspect_PanAndScan;
}
```